The architecture diagram for a board-game rules assistant labels its agent backend "stateless, keeps nothing after replying." The backend is Claude Managed Agents (beta), and a reviewer asks the developer to check that label before it is shown to new hires.

The label is wrong. In Claude Managed Agents, sessions are stateful resources, and their transcripts persist until you delete them. A finished reply does not remove anything, so the diagram should show stored transcripts and a step in which the app deletes the sessions it no longer wants.

For the same diagram's notes: Claude Managed Agents is not eligible for zero data retention (ZDR). There is a single exception, self-hosted Managed Agents under Legacy ZDR. Outside that exception, an application that must meet ZDR requirements cannot rely on Managed Agents.